**When a tool call is refused, I want to show which tool it was, which subagent tried it and why. What can I read from the event?**

`SDKPermissionDeniedMessage` in the TypeScript Agent SDK (`subtype: "permission_denied"`) always includes three details about the call. `tool_name` names the denied tool, `tool_use_id` is the ID of the `tool_use` block the denial answers, and `message` is the rejection text returned to the model.

Three more fields are optional. `agent_id` holds the subagent ID when the call originated inside a subagent, mirroring the field on `can_use_tool` for host-side routing. `decision_reason_type` identifies the component that decided, with values such as `"rule"`, `"mode"`, `"classifier"` or `"asyncAgent"`. `decision_reason` gives that component's human-readable reason when one is available.